**Official Slack MCP server documentation**

The official documentation for the Slack MCP server is at https://docs.slack.dev/ai/mcp-server/. The README of the Slack plugin, which integrates Slack with Claude Code and Cursor IDE, links to it as a resource. For questions about the server or for integration issues, the README sends users to that documentation or to their Slack workspace administrator.